Getting the right certificate authority (CA) fingerprint from a Claude Enterprise MCP tunnel install depends on pointing at that specific install, which matters when several share a cluster or host. If the install is located by a deployment directory, each install's own directory is the one to use, and that is the Docker Compose case. If it is located by an install name plus a cluster context, both must be its own, which is the Helm case.